With her list of sequencing files ready, a postdoc studying human cells asks for the shortest command that will process her real data. The bio-research plugin's reference for nf-core/atacseq (in the GitHub repository anthropics/knowledge-work-plugins) gives this minimal run for version 2.1.2:

```bash
nextflow run nf-core/atacseq -r 2.1.2 -profile docker \
    --input samplesheet.csv --outdir results --genome GRCh38 --read_length 50
```

Here `-r 2.1.2` names the pipeline version and `-profile docker` selects the Docker profile. `--input` points to the samplesheet, the CSV that lists each sample's paired FASTQ files and replicate number, and `--outdir` names the results folder. The command states `--genome GRCh38` because the reference shows no default for that parameter. `--read_length 50` gives the read length used for optimizing MACS2, the pipeline's peak caller.